The founder of a two-person medical device startup reads a freshly generated trial protocol, finds it thorough, and wonders whether he can start recruiting patients from it.

The clinical-trial-protocol skill in Anthropic's anthropics/life-sciences repository treats its output as a draft. The example summary for Step 4, the operations and statistics subskill, includes a DRAFT disclaimer that calls the protocol preliminary and names five requirements:

```
⚠️  DRAFT STATUS: This protocol is preliminary and requires:
  • Biostatistician review and validation of sample size
  • Clinical expert review of all content
  • IRB approval before implementation
  • FDA Pre-Submission or IND/IDE feedback
  • Legal/compliance review
```

IRB stands for Institutional Review Board, IND for Investigational New Drug and IDE for Investigational Device Exemption. Under that disclaimer, the founder needs IRB approval before implementing the protocol, along with the four other reviews.